**Replacing improvised instructions with one tested version**

When users improvise, each person sends different instructions for the same task. The author of a Model Context Protocol (MCP) server can instead test and refine a single version before any user sees it, which provides quality control. All users then receive that identical high-quality text, which provides consistency. Both benefits come from defining the instructions on the server as an MCP prompt.